"Do I need to switch on the reasoning step before the model will use it?" Dong-hyun asks a colleague. He builds an internal assistant for analysts at a logistics firm, and he is drafting the configuration for a move to Anthropic's newer models.

With Claude Fable 5.1, he has nothing to switch on. Anthropic's changelog lists always-on adaptive thinking as a feature of both Claude Fable 5.1 and Claude Mythos 5.1, the model that shipped alongside it for Project Glasswing participants. Thinking is the reasoning the model does while working on a request, and on these two models adaptive thinking is always active.

One related rule matters for his design. Thinking blocks, the pieces of output that hold this reasoning, can be sent back only to the model that produced them or to a newer one.